**Does a long pause tie up an HTTP request to Claude?**

It doesn't. Imagine a build that the application answered with a running result (`status: "running"`) on the Claude Messages API. Claude's next response calls `wait` and returns in full. From that moment nothing is in flight between the application and the API. The application delays its `tool_result` for `wait` while the build goes on, and all of the waiting happens in the application's own code. In async tools, this deliberate delay is called holding the `wait` call.